`main.tf`, created in an empty directory, is the starting file for the Anthropic Terraform provider (beta). It names the provider's source, declares a string variable for the organization ID, and passes that variable to the provider block:

```hcl
terraform {
  required_providers {
    anthropic = {
      source = "anthropics/anthropic"
    }
  }
}

variable "organization_id" {
  type = string
}

provider "anthropic" {
  organization_id = var.organization_id
}
```

With this file saved, `terraform init` installs the provider from the Terraform Registry.